# Questions about `tool_options` in the Anthropic Ruby SDK

**Several of my tools need `strict: true`. Must each class repeat it?**

No. A subclass starts from its superclass's options, so a common base class can hold the setting:

```ruby
class StrictTool < Anthropic::BaseTool
  tool_options strict: true
end

class Calculator < StrictTool
  doc "i am a calculator and i am good at math"
  input_schema CalculatorInput
  tool_options cache_control: {type: :ephemeral}
  # ...
end
```

`CalculatorInput` is the tool's input schema. `Calculator` goes out with `strict: true` as well as its own `cache_control`.

**What do those two options do?**

`strict: true` guarantees that tool calls conform to the schema. `cache_control: {type: :ephemeral}` places a prompt-caching breakpoint after this tool.

**Does calling `tool_options` twice discard the first call?**

It doesn't. The later call is merged into the options already declared.

**Which properties belong in `tool_options`?**

Every tool definition property except three. The `description` comes from `doc`, the `input_schema` comes from the `input_schema` declaration, and the `name` is derived from the class name. That leaves properties like `defer_loading`, `allowed_callers`, `eager_input_streaming`, `input_examples`, `strict` and `cache_control` for `tool_options`.

**Are the options only for the tool runner?**

They apply more widely. Whenever the tool is passed in `tools:`, its options are sent, whether the call is `create`, `stream` or the beta auto-looping tool runner.